On the fourth turn of a recipe-planning chat, the request to the Claude API should contain the first three exchanges plus the new user message, not the new message alone. The application is responsible for saving those turns and sending them again each time. This follows from the API being stateless. A message thread is the exception, since using one removes the need to send the complete history with each request.